**When the protocol and the user disagree on study design**

Suppose a protocol's Section 4 (Study Design) describes a non-inferiority trial, but the user keeps the superiority default when asked about design during sample size prompting. Keeping that default is treated as an answer, so the two now name different designs. One of them is wrong, and the user needs the chance to fix it. For this reason the instructions have Claude point out the difference to the user whenever such a mismatch occurs. The rule comes from the clinical-trial-protocol skill in the anthropics/life-sciences GitHub repository.